Deep understanding of a codebase, in Anthropic's Feature Development Plugin, comes from Claude reading files itself after exploration agents have pointed them out. The agents hand back analyses naming key files, the workflow has Claude read all of those files, and the user receives a comprehensive summary of what was found. This sequence closes Phase 2, Codebase Exploration, of the `/feature-dev` workflow, and the agents involved are the `code-explorer` agents.